Tool wrapping means taking reference material out of the system prompt and exposing it through a tool the model can call, such as a `read_manual` tool. The Claude Cookbook's cost-optimization eval (August 9, 2026) tried it on a Claude API claims agent running Sonnet at medium effort with caching. Cost came to about $0.021 per task, close to what an explicit system cache breakpoint achieved, but both trials scored 9/10 instead of 10/10. The model saw only the parts of the manual it thought to fetch, so borderline escalation cases could be decided from a partial reading or exhaust the turn limit while paging.